A developer building a writing assistant plans to try several Claude models before choosing one. To be safe, they have started on a lookup table recording which models can be reached through which interface.

For the Messages API, the direct prompting interface at `/v1/messages`, that table is unnecessary: it is available on every Claude model. Individual request features can still depend on the model. A prefill, meaning an `assistant` message placed last in `messages`, is accepted only by Claude 4.5 and earlier models that aren't retired on the platform in use.

On data handling, the Messages API is eligible for zero data retention, with restrictions that apply to the models Anthropic designates as Covered Models. It is also eligible for HIPAA readiness. Availability on every model therefore doesn't mean identical zero data retention terms on every model.